The review-issue command in anthropics/claude-cookbooks has Claude evaluate a Cookbook Proposal, a GitHub issue that proposes new content or significant additions, against three criteria. The command phrases them as questions:

- "Does it focus on Claude API/SDK capabilities directly?"
- "Is it practical with clear educational value?"
- "Is it differentiated from existing content?"

Claude is also told to thank the author for the proposal when drafting the reply.